**Q: How often does the MCP SDK WG meet, and where does it talk between meetings?**

The Model Context Protocol SDK Working Group holds a Working Session on a biweekly schedule, and each session lasts 45 minutes. The session's purpose is release coordination, tier reviews for the official MCP SDKs, and cross-SDK design.

Communication happens in two places. One is the `#general-sdk-dev` Discord channel. The other is the SDK Working Group category in GitHub Discussions of the modelcontextprotocol/modelcontextprotocol repository, at github.com/modelcontextprotocol/modelcontextprotocol/discussions. GitHub Discussions is also where the group aims to record tier advancement and relegation decisions along with their rationale.